A Claude Code loop that keeps running and won't stop is one of the problems addressed in an Anthropic webinar led by Mark Nowicki of the Applied AI team, which teaches how to fix it. Attendees are also offered take-home loop recipes that are runnable and meant to be rerun on their own codebase. Both the fix and the recipes come from the session called "Startup Builds: Getting Started with Loops."